**Q: I run IT for a healthcare company. My understanding is that we can switch Claude Tag on for just a few Slack channels and leave it off everywhere else. Is that right?**

That's right. With Claude Tag (beta), Anthropic's product that puts Claude in Slack as a teammate, admins decide where it works and what it can reach. It can be off by default and enabled only in approved channels. Direct messages (DMs) can be disabled, and connectors can be scoped per channel. Anthropic's September 14, 2026 article on healthcare use presented these controls as the way teams keep Claude Tag out of channels and systems that hold protected health information (PHI). The article also noted that Claude Tag wasn't yet covered by Anthropic's Business Associate Agreement.